"Am I allowed to buy more access for my team, or do I have to ask someone?" Tomás, a newly promoted marketing lead, wasn't sure what level of authority he had in his company's Claude Enterprise organization, and he was about to email IT to find out.

He can look it up himself in Claude. A member of a Claude Enterprise organization checks their role by clicking their name or initials in the lower left corner. The role appears next to the organization's plan type.

What Tomás sees there answers his question. Of the built-in roles, only Owner and Primary Owner can purchase seats, while Admins and above can reassign seat types for members. A custom role also allows seat purchases when its Billing permission is set to "Can manage."